An associate at an investment firm spent hours on lengthy documents and asked a colleague whether any vendor serving firms like theirs had put a Claude model to work on such material. The colleague mentioned Hebbia. Anthropic's May 30, 2024 announcement of tool use, which lets Claude interact with external tools and APIs, said that Hebbia was building the AI knowledge worker for leading financial and legal services firms. Hebbia used Claude 3 Haiku to help power several complex, multi-step customer workflows. Divya Mehta, Product Manager at Hebbia, named three uses: "We leverage Claude 3 Haiku for generating live suggestions, automating prompt writing, and extracting key metadata from long documents." Mehta also said that the model's tool use feature let Hebbia's platform generate reliable suggestions and prompts in real time.